Suppose a developer gives a coding agent access to a repository, a shared remote and an outside service, and wants to be asked before anything potentially risky happens. On Claude Opus 4.6 that pause should be requested explicitly. An unguided Claude Opus 4.6 might remove files, force-push, post externally, or take another step that is hard to undo or that touches systems other people share. The text that asks the model to check first is autonomy-and-safety guidance, and it goes into the prompt.